Priya, a backend developer, keeps rewriting a prompt for an app that calls Claude on Amazon Bedrock. After every edit she reads a few answers and decides by gut feeling whether they improved, and her teammate often disagrees.

What she lacks is a grader, the part of a prompt evaluation workflow that judges results. A grader takes the model's output and returns measurable feedback, which gives an objective signal about output quality. The feedback is typically a number between 1 and 10, where 10 represents high quality and 1 represents poor quality.

Claude Academy's Claude with Amazon Bedrock course builds its evaluations around this idea. Priya passes each output that her prompt produces to a grader and records the number that comes back. She and her teammate can then discuss a 4 or a 9 instead of trading impressions.